Query strings play no part when a Claude Tag domain entry (an allow or block rule in a Bundle) checks a request's path. For a request to `/reports/q3?format=csv`, the text being compared is `/reports/q3`, and it is the decoded form of that path. The expressions doing the comparison use RE2 syntax and live in `match.path_patterns`. This Python SDK update, through the beta Claude Tag API for Claude Enterprise organizations, replaces an entry's stored list:

```python
client = anthropic.Anthropic()

domain = client.beta.organization.claude_tag.bundles.domains.update(
    "apr_01Tk7mWb4XcQ9dF2yLs8Vn3e",
    bundle_id="capp_011CZkZjLP1cWxj5EtMmdgbq",
    match={"path_patterns": ["^/reports/"]},
)
```